**Smallest Java program that asks Claude Opus 4.6 something over Amazon Bedrock and prints the answer?**

Give the Anthropic Java SDK's client builder a Bedrock backend, send a message with a Bedrock model ID, then print the text blocks:

```java
import com.anthropic.client.AnthropicClient;
import com.anthropic.client.okhttp.AnthropicOkHttpClient;
import com.anthropic.bedrock.backends.BedrockBackend;
import com.anthropic.models.messages.MessageCreateParams;
import com.anthropic.models.messages.Message;

void main() {
    AnthropicClient client = AnthropicOkHttpClient.builder()
        .backend(BedrockBackend.fromEnv())
        .build();

    MessageCreateParams params = MessageCreateParams.builder()
        .model("global.anthropic.claude-opus-4-6-v1")
        .maxTokens(1024L)
        .addUserMessage("Name the largest moon of Saturn.")
        .build();

    Message response = client.messages().create(params);
    response.content().stream()
        .flatMap(block -> block.text().stream())
        .forEach(textBlock -> IO.println(textBlock.text()));
}
```

`BedrockBackend.fromEnv()` is the piece that directs the client to Bedrock. Depend on `anthropic-java` and `anthropic-java-bedrock` at major version 2, since models numbered 4.6 or lower don't support API version `2026-10-21` on Bedrock and can return a 400 error.